Claude Platform on AWS supports web domain restrictions, the feature that limits which hosts Claude's `web_search` and `web_fetch` tools can reach, through two APIs. The Messages API has Available status there, and Managed Agents has Beta status. Both cover all models. In the Messages API, `allowed_domains` or `blocked_domains` goes on the tool in the request. In Managed Agents, the same fields go on the agent toolset's `web_search` and `web_fetch` entries, and the `managed-agents-2026-04-01` beta header is required.